A game-server programmer, new to video work, needs a build file for his first session bot. He wants to know the minimum tool versions and what to link.

The CMakeLists.txt template in the Zoom plugin's `video-sdk/linux` skill (Anthropic's knowledge-work-plugins repository) covers this for the Zoom Video SDK on Linux. It requires CMake 3.14 and C++17, and finds `glib-2.0` through PkgConfig. These are the relevant lines:

```cmake
cmake_minimum_required(VERSION 3.14)
set(CMAKE_CXX_STANDARD 17)
find_package(PkgConfig REQUIRED)
pkg_check_modules(GLIB REQUIRED glib-2.0)

target_link_libraries(${PROJECT_NAME}
    videosdk
    ${GLIB_LIBRARIES}
    pthread
    Qt5Core Qt5Gui Qt5Network Qt5Qml Qt5Quick
)

set_target_properties(${PROJECT_NAME} PROPERTIES
    BUILD_RPATH "${CMAKE_SOURCE_DIR}/lib/zoom_video_sdk"
    INSTALL_RPATH "${CMAKE_SOURCE_DIR}/lib/zoom_video_sdk"
    RUNTIME_OUTPUT_DIRECTORY ${CMAKE_SOURCE_DIR}/bin
)
```

The executable links `videosdk`, the GLib libraries, `pthread` and five Qt5 libraries. Both `BUILD_RPATH` and `INSTALL_RPATH` point to `lib/zoom_video_sdk`, the folder that holds the SDK and Qt5 libraries, and the build output goes to `bin`.